Researchers in a marine lab complain that their analysis agent's approval pop-up shows only a tool name. They can't tell which file is involved, why they are being asked, or which helper agent wants it.

The TypeScript Agent SDK passes that context to the `canUseTool` permission callback through three optional fields of its `options` argument. `blockedPath` is the file path that triggered the request, if applicable. `decisionReason` explains why the request was triggered. `agentID` is the sub-agent's ID when the call runs within a sub-agent. Any of them can be missing, so the code checks each one.

```typescript
import type { CanUseTool } from "@anthropic-ai/claude-agent-sdk";

// popup is the app's own function
const canUseTool: CanUseTool = async (toolName, input, options) => {
  const { blockedPath, decisionReason, agentID } = options;
  const details = [toolName, blockedPath, decisionReason, agentID].filter(Boolean);
  return (await popup(details.join("\n")))
    ? { behavior: "allow" }
    : { behavior: "deny", message: "Declined." };
};
```